The configure command of Anthropic's hookify plugin, which enables or disables hookify rules, declares five tools in the `allowed-tools` field of its frontmatter:

```
allowed-tools: ["Glob", "Read", "Edit", "AskUserQuestion", "Skill"]
```

Before any of its steps, the command tells Claude to load the `hookify:writing-rules` skill first so that it understands the rule format. In the steps that follow, Glob finds the rule files, Read and Edit open and change them, and AskUserQuestion lets the user select rules.